**`echo "$server"` prints a blank line**

*I'm following the Kubernetes restore steps for self-hosted Claude Managed Agents, and later commands use a `$server` variable. Mine is empty. What should be in it?*

It should hold the name of your server's Deployment, which you look up by label in the `cma-server` namespace:

```bash
server=$(kubectl -n cma-server get deployment -l anthropic.com/role=server -o jsonpath='{.items[*].metadata.name}')
echo "$server"
```

The selector `anthropic.com/role=server` finds the Deployment, and the JSONPath expression extracts its name. When the `echo` shows nothing, verify that `kubectl` is pointed at the correct cluster, then run the lookup again. Get a value before you continue, because the command that stops the servers for the database swap scales `deployment/$server`.